**Worked example: a repair ticket from Claude Opus 5 with the Anthropic Python SDK**

An apartment management company wants each tenant message turned into a ticket with four fields: the apartment, the kind of worker to send, whether the job is urgent, and a short description. Structured outputs, the Claude API feature that makes a reply follow a JSON schema, suits this job.

The schema stops at those four fields on purpose. Extra fields make Claude's replies slower and more expensive, so anything the app won't read stays out.

```python
import anthropic

client = anthropic.Anthropic()

TICKET_SCHEMA = {
    "type": "object",
    "properties": {
        "unit": {"type": "string"},
        "trade": {
            "type": "string",
            "enum": ["plumbing", "electrical", "heating", "other"],
        },
        "urgent": {"type": "boolean"},
        "summary": {"type": "string"},
    },
    "required": ["unit", "trade", "urgent", "summary"],
    "additionalProperties": False,
}


def ask_claude(message, max_tokens):
    return client.messages.create(
        model="claude-opus-5",
        max_tokens=max_tokens,
        messages=[{
            "role": "user",
            "content": f"Write a repair ticket for this message: {message}",
        }],
        output_config={
            "format": {"type": "json_schema", "schema": TICKET_SCHEMA}
        },
    )
```

Under `properties`, each field has a type, so `urgent` is always `true` or `false`. The `required` list makes all four fields mandatory, and `additionalProperties` is `False` to keep other fields out.

The `enum` on `trade` gives the four values that Claude can pick from. Claude Opus 5 might still change a value's capitalization, so the app ignores capitalization when it reads `trade`.

The prompt is one short sentence that names no fields. It doesn't need to, because the schema inside `output_config` under `format`, with type `json_schema`, already lists them. Before parsing the reply, the app checks `stop_reason` in the response to confirm that Claude finished.